A grocery price-comparison agent checks several stores, and each lookup is slow. When Claude asks for four lookups in one message, Nnamdi expects to need his own goroutines, a wait group and some sorting logic to run them together and keep the answers lined up.

None of that is required with the Anthropic Go SDK's tool runner for messages, created with `client.Beta.Messages.NewToolRunner`. When Claude requests multiple tool calls in a single message, the runner executes them in parallel using an `errgroup`. The four lookups run concurrently for better performance, context cancellation is handled properly, and the results are returned in the correct order. Nnamdi writes only the handler for one lookup, for instance with `toolrunner.NewBetaToolFromJSONSchema`.

This describes the messages runner. The SDK's self-hosted helpers for managed-agents sessions have a different default: there, calls run one at a time.